**Q: Allowed values for status and intent on a FHIR MedicationRequest?**

Anthropic's `fhir-developer-skill`, part of the Claude for Healthcare plugin in the anthropics/healthcare repository, lists eight values for each field. MedicationRequest.status takes:

```
active | on-hold | cancelled | completed | entered-in-error | stopped | draft | unknown
```

MedicationRequest.intent takes:

```
proposal | plan | order | original-order | reflex-order | filler-order | instance-order | option
```

The intent list includes plain `order` and four hyphenated variants of it. The skill marks both `status` and `intent` as required on a FHIR R4 MedicationRequest, and it assigns `422 Unprocessable Entity` to a missing required field or an invalid value.